David Gross, Head of Options Technology at the trading firm Optiver, credited Claude Code for the firm's rewrite of a large options trading system from C to C++. "Claude Code made this migration possible," he said. "We would simply never have started such a massive project without it. To this day, this remains by far the largest codebase transformation we've undertaken."